Lucía is a freelance developer making a research helper for a newsroom. Its main tool looks things up on the web. She wants to declare two properties: the tool alters nothing, and it deals with the outside world.

The Python Agent SDK lets her state both in the tool's definition. She imports `tool` and `ToolAnnotations` from `claude_agent_sdk`, then passes the behavioral hints through the decorator's `annotations` argument:

```python
from claude_agent_sdk import tool, ToolAnnotations
from typing import Any


@tool(
    "search",
    "Search the web",
    {"query": str},
    annotations=ToolAnnotations(readOnlyHint=True, openWorldHint=True),
)
async def search(args: dict[str, Any]) -> dict[str, Any]:
    return {"content": [{"type": "text", "text": f"Results for: {args['query']}"}]}
```

`readOnlyHint=True` says the tool does not modify its environment, and `openWorldHint=True` says it interacts with external entities. She replaces the placeholder return text with her real search logic. Clients shouldn't use either hint for security decisions.